**Native file dialogs keep breaking my form-filling agent. Does Claude's browser use tool have a way around them?**

Yes. The optional `file_upload` member of `browser_toolset_20260801` sets files directly on the page's `<input type="file">` element, which is more reliable than driving the native chooser. It is disabled by default, and `"configs": {"file_upload": {"enabled": true}}` on the toolset entry turns it on.

Build the path check before you enable it. Your executor, the code that performs the browser calls, must resolve each path Claude supplies, following symlinks and `..` segments, and accept nothing that lands outside a dedicated, allowlisted upload directory. That directory should hold only files meant for the task, and it should not be the browser's download directory.